Someone building a model-training assistant wants to feed Claude the loss after each epoch of a long run. A search for "progress update" leads to "Progress updates between tool calls" on Claude Platform's Thinking docs page, and nothing there describes sending epoch numbers.

The term has two meanings. On that page, a progress update is Claude's own note, text that Claude writes between tool calls. On some models such text returns as a `thinking` block, empty at the default `thinking.display`. It isn't a result that the application sends.

The epoch numbers need the other meaning, from async tools on the Messages API. After answering the training call with a first `status: "running"` result, the application later sends another `tool_result` for the same call, with output:

```json
{ "type": "tool_result", "tool_use_id": "toolu_09", "status": "running", "content": "Run 5: epoch 3 of 10, loss 0.42" }
```